A graduate student is building an agent that reads dozens of long history papers, discusses them with her, and resumes the next day. The window fills with paper text, the analysis runs very long, and yesterday's findings vanish overnight. She wants to know which single fix to apply.

Those are three different problems, and a long-running research agent naturally hits all of them. Each maps to a feature of Anthropic's API:

- **Bulky document reads** call for tool-result clearing, part of context editing, which drops old results that can be fetched again.
- **Long analytical conversations** call for server-side compaction, which distills the window into a high-fidelity summary.
- **Knowledge that must survive between sessions** calls for the memory tool, with which the agent writes notes to persistent external storage.

The three can be used independently or together, so she should diagnose each symptom and apply the feature that targets it.